# Design Note: A Team Workflow for Repurposing Content with Claude

**Goal.** Let a marketing team turn each new article into channel-specific copy in Claude.ai and review it together.

**Home for the work: a Project.** Because the task recurs, the team creates a Claude Project named "Content Production". Project Knowledge stores the brand guidelines, past examples and platform best practices, and the project instructions explain how to maintain the brand voice. This makes every repurposing task quicker and closer to the brand.

**Output shape: one artifact plus separate files.** Each request asks Claude to start with an interactive artifact, a single page gathering all outputs for review, and also to deliver an individual file per format. Screenshots attached to the request give Claude a design style to match in the artifact.

**Reference for scope.** Claude Academy's example, built from one blog post, shows what such a package contained: an 8-slide LinkedIn carousel delivered as PowerPoint, a Twitter thread of 10 tweets, 5 emails progressing from problem to solution to evidence to implementation, podcast talking points, an infographic outline with a detailed visual specification, and an interactive HTML showcase navigated by tabs.

**Division of labor.** Claude generates the structure, and the writer then personalizes it with their own insights. Seeing all the pieces together in the artifact helps the writer pinpoint where refinement is needed.

**Sharing.** Once the artifact exists, the writer publishes it, which produces a shareable URL for teammates and stakeholders. Reviewers need no Claude account to view a published artifact, so the link also works for stakeholders who do not use Claude.